**One corrupt file shouldn't sink the night's batch**

Each evening, an equipment-rental firm feeds the day's signed contracts to an agent. A few scans are always unreadable. The developer wants the rest processed anyway, a list of what was skipped, and a cap on how long the job takes.

With dynamic workflows in Claude Managed Agents (beta), the agent writes the program behind a workflow run, the background job that runs many agents and combines their results. Failure handling and duration can be requested in plain language in the system prompt:

```text
One agent failing must not fail the run. If an agent fails to read a contract, list that contract as not covered. When the run ends, tell me which contracts weren't covered. Give the run a one-hour time limit.
```

The "not covered" list keeps the gaps visible when the run finishes. The agent needs `workflows` enabled under the `multiagent_20261001` type, which Amazon Bedrock doesn't support.